In Google Ads, the Windsor.ai plugin for Claude can create Search and Display campaigns, ad groups and responsive search ads, and it can pause or enable them. Its marketplace listing says it can also set budgets, bidding strategies, target CPA (cost per acquisition) or ROAS (return on ad spend), geo and language targeting, ad schedules, keywords, negative keywords and Customer Match lists. Claude asks for confirmation before each change, and new campaigns and ads are created paused.